Members of a homeowners' association get meeting packets by email, and the mail server bounces oversized attachments. The developer currently downloads each packet Claude generates, measures it, and only then chooses between attaching it and sending a link.

A metadata lookup in the Claude Files API answers the question directly. Each document created by an Agent Skill is referenced by a file ID shaped like `file_011CNha8iCJcU1wXNR6q4V8w`. Passing that ID to `client.files.retrieve_metadata` in the Python SDK returns the file's `filename` and its `size_bytes`, which is the size in bytes.

```python
client = anthropic.Anthropic()
file_id = "file_011CNha8iCJcU1wXNR6q4V8w"

file_info = client.files.retrieve_metadata(file_id=file_id)
print(f"Filename: {file_info.filename}, Size: {file_info.size_bytes} bytes")
```

The mailer can compare `size_bytes` with its own attachment limit. The content itself still comes from `client.files.download(file_id=file_id)`.